**Getting structured tool output into a Python application**

When application code written with the Python Claude Agent SDK needs a tool's output as structured data, a handler defined with `@tool` is not enough, since the decorator doesn't forward `structuredContent` (the result's optional JSON object). The object has to come from a different server. One option is to run a separate MCP server and connect to it. The other stays in process: create an `mcp.server.Server` object and pass it in an `McpSdkServerConfig`, on Python Agent SDK 0.2.140 or later. With either, the application reads the data from the `tool_use_result` field.